**Surely I can skip a step and ask Seedance to draw the captions in my prompt? The dialogue is already written there.**

The quickdesign skill in anthropics/claude-plugins-community rules that out: it tells Claude never to let Seedance burn captions through the prompt. Seedance is a video generation model that the QuickDesign CLI can call, and the CLI's README lists it as Seedance 2.0. According to the skill, subtitles that Seedance derives from a prompt hallucinate, producing partial sentences, paraphrased words and wrong timing.

The dedicated subtitle endpoint behind `quickdesign video subtitle` runs real ASR (automatic speech recognition) on the generated audio, so it works from what is actually spoken. The skill also has Claude include the line `No subtitles, no captions, no on-screen text overlays` in every Seedance prompt.